Writing Python to parse, filter and cross-reference search results, instead of reasoning over raw HTML in context, is the behavior one customer observed in Claude Opus 4.6 with dynamic filtering, the code-based filtering in Anthropic's web search and web fetch tools. The customer summed it up by saying the model "behaves like an actual researcher." That remark, quoted by Anthropic in February 2026, came from Gareth Jones of Quora, the company behind the Poe platform.